**Why unknown values pass through, except in security decisions**

A failure in streaming or middleware code tears down the response the caller is receiving, so that code in particular must tolerate values it has never seen. Such values turn up because the API gains new fields, enum members and union variants. An installed SDK version is expected to hand them along untouched. Permission and security decisions work the opposite way and deny on anything unrecognized. Anthropic writes both the rule and its exception in the CLAUDE.md file of the anthropic-sdk-rust repository.